Claude Opus 5 bills $5 per million input tokens and $25 per million output tokens, which is Claude Opus 4.8's pricing and half the cost of Claude Fable 5.1. It is a drop-in upgrade from Claude Opus 4.8 with the same feature set, and a step-change over it, strongest on deep reasoning, agentic and long-horizon work, and test-time compute scaling. Its target is complex agentic coding and enterprise work. The Fable models remain the highest-capability tier on Claude Platform.